One object for a location's forecast and one array for a state's alerts: these are the two shapes of structured content (JSON returned beside the text) in the example Rust `rmcp` weather server for the Model Context Protocol (MCP). The object holds `latitude`, `longitude` and `periods: Vec<Period>`, with the soonest period first; it is `Forecast`, returned by `get_forecast`. The array, a top-level form that needs MCP revision 2026-07-28, comes from `get_alerts` and holds elements of type `Alert`:

```rust
#[derive(Debug, Serialize, JsonSchema)]
pub struct Alert {
    event: String,
    area: String,
    severity: String,
    description: String,
    instructions: String,
}
```